Status `503` from the Claude Tag API, a beta for Claude Enterprise organizations only, has different causes for a Bundle's two lists. On repositories, either GitHub failed or refused Claude's requests, or Anthropic couldn't complete a check, and the API might have stored part or all of the change. On plugins, Anthropic couldn't read the list or couldn't complete a check, and the API might have stored the change. In both cases the error doesn't prove that nothing was saved.